Dealing with a failing compliance test involves finding it, learning how that particular test can be remediated, and changing code to fix it. A user can do each of these directly in a Claude session: list the failing tests, pull test-specific remediation context, and make the code changes. The tool that provides this is the Vanta plugin, which connects Claude to Vanta's security and compliance platform.